A second-year nursing student has lectures four mornings a week, two essay deadlines, evening shifts at a café and a standing climbing night with friends. She already uses Claude to talk through her coursework, and she would like to sort out the week in that same conversation instead of juggling separate lists.

Goony fits this need. It is a weekly planner plugin listed in the Claude marketplace, and its listing says it plans a whole week right from the user's chat with Claude. The listing names the kinds of commitments it covers: classes, deadlines, gym, shifts and plans with friends. That range matches her mix of study, paid work and social time.

To start, she opens Goony's marketplace page and selects "Add to Claude," which opens in a new tab. She then tells Claude what her week looks like, and Goony builds the plan.